A team that keeps its knowledge in Notion gets an included MCP server with Anthropic's Engineering plugin, published in the knowledge-work-plugins GitHub repository. Confluence, Guru and Coda are named as other options for teams on different products, and any MCP server in the category works. The category that holds these four products is Knowledge base, and the placeholder that plugin files use for it is `~~knowledge base`.